**Q: If a worker in /math-proof:siege reports that a question is a known open problem, I assume later rounds treat it as closed and move on?**

They are told not to. The plan brief that guides the judge in the math-proof plugin's siege skill says a verdict of "established: open", or a verdict that the goal is beyond the state of the art, is not final. Later rounds must not inherit it as settled. The judge is instructed to reopen the question and aim attempt queries directly at it. An attempt query, marked by the first line `kind: attempt`, tries to prove the question, refute it, or reduce it to something strictly easier.